Before a sprint begins, a project lead named Daniel wants a list of every key, token and identifier his team must have in hand to put Zoom meetings inside their Electron app. Attendees will join calls, and staff will sometimes start them as hosts.

The Meeting SDK Electron preflight runbook in the Zoom plugin of Anthropic's knowledge-work-plugins repository names three groups of required credentials. The first is the Meeting SDK app credentials, meaning the Client ID and Secret. The second is a Meeting SDK signature/JWT, which the runbook specifies as backend-generated, so Daniel assigns that piece to the server team. The third is the meeting identifiers: `meetingNumber` and the password.

One item is conditional. A ZAK, the credential the runbook ties to host start flows, is included when needed. Since Daniel's staff will start meetings as hosts, it goes on his list.